You have about 46 hours, counted from the request, to get a broken bucket working again, and every workspace has to stay on that bucket, or data can be lost. Anthropic's retries end by about 72 hours after the request. Deletion follows, nobody can undo it, and the data doesn't move to Anthropic-managed storage. Alert your Anthropic account team once you see a failure. This timeline applies when Enterprise Frontier Safeguards (EFS, in beta) can't write Sealed Safety Data, its encrypted prompts, responses, and model reasoning, to a Google Cloud Storage bucket.